**Claude Desktop .deb download on Linux dies with `Remote file name has no length`. Meaning?**

The `curl` command that downloads the Claude Desktop `.deb` for Linux (beta) first looks up a package path in the index of Anthropic's apt repository. `Remote file name has no length` means that lookup came back empty. One possible cause is that the index couldn't be fetched, for example because your network blocks `downloads.claude.ai`. Another is that no package exists for your architecture.

Check both. Confirm that your network can reach `downloads.claude.ai`, and then run:

```bash
dpkg --print-architecture
```

The output should be `amd64` or `arm64`. The repository publishes Claude Desktop packages for those two architectures and no others.